**`dangerouslyDisableSandbox` in tool input (TypeScript Agent SDK)**

`dangerouslyDisableSandbox: true` is a value that the model sets in a tool's input to request running a command outside the sandbox. The request is possible when `allowUnsandboxedCommands` is enabled in the `sandbox` option of `query()`, and that setting defaults to `true`. Claude Code evaluates permissions for each such request. A command that runs this way has full system access, so `canUseTool`, the handler in which your application allows or denies tool calls, must validate these requests carefully. Some requests skip the handler, for example when an allow rule approves the command.

```typescript
sandbox: {
  enabled: true,
  allowUnsandboxedCommands: true // Model can request unsandboxed execution
}
```